**I expected Claude Desktop on 3P to drop to a browser or device code on its own whenever the OS broker is missing. Isn't that how it behaves?**

Not for inference sign-in. The OS identity broker is the operating system's Microsoft sign-in component. It doesn't exist on Linux, and it can be unavailable on a Windows or macOS device. In either case, the Foundry, gateway, Amazon Bedrock and Workforce Identity flows by default display an error that names the browser flow as the alternative, and they don't switch to a browser or device-code flow themselves. Managed MCP servers act differently: with no broker available, they fall back to the system browser.